**Q: Every month I build numbers in Excel, move them into a slide deck, then write up a memo. Do I have to explain everything to Claude again in each app?**

You don't. Claude for Excel shares context with Claude for PowerPoint, Claude for Word, and Claude for Outlook. A single conversation can therefore span your open workbook, presentation, document, and inbox, which covers the spreadsheet, deck, and memo in your monthly routine.

Shared context is different from saved preferences. The Instructions field in the Excel add-in's Settings applies only to Excel and is separate from Instructions set in PowerPoint or Word.